Noah, a student trying out his first chatbot, types a question and gets nothing for ten seconds. He assumes it has frozen, kills the program, restarts it, and does the same thing again. He is running the Ruby client from the Model Context Protocol (MCP) "Build an MCP client" tutorial, and the pause is expected. The first response might take up to 30 seconds to return. During that time the MCP server initializes, Claude processes the query, and any requested tools are executed.

The right move is to leave the process alone during this initial waiting period instead of interrupting it. Subsequent responses are typically faster. Noah should start the client once, for example with `bundle exec ruby client.rb ./server/weather.rb`, enter his query, and allow up to half a minute for the first answer.